mcp-server-fhir from anthropics/healthcare decodes RTF (Rich Text Format) documents with a minimal routine, not a full parser. It performs a group-aware strip with handling for cp1252, `\uN` and `\bin`. The README calls this fine for EHR (electronic health record) note bodies, but exotic RTF such as nested tables and fields degrades to plain text.